The Open Targets connector gives Claude access to the Open Targets Platform, where drug targets are identified and prioritized by disease association. An individual Claude user sets it up in three steps:

1. Navigate to Settings > Connectors.
2. Find "Open Targets".
3. Click "Connect".